**Blocking a single plugin from an allowed Claude Code marketplace**

*Q: We allow a marketplace in `strictKnownMarketplaces`, but it contains one plugin we don't want. Can I narrow the allowlist entry so it skips that plugin?*

The allowlist can't do that. `strictKnownMarketplaces` matches marketplace sources, such as a GitHub repository, and doesn't select among the entries inside a marketplace. Claude Code has no dedicated key for restricting entries within an allowed one.

The control to use is `enabledPlugins` in managed settings. Set the unwanted plugin to `false` there:

```json
{
  "enabledPlugins": {
    "deploy-helper@your-marketplace": false
  }
}
```

The marketplace stays allowed while that one plugin is blocked.